A pass rate of just 1% was where models once stood on a trading firm's in-house tests of AI agents. Those tests compare an agent's output with work the firm's engineers have already completed, grading it on quality, accuracy and trustworthiness. Models eventually outgrew the tests, so a harder agentic coding evaluation was built. According to Anthropic's case study, the firm behind these evaluations is Jane Street.